**I keep a cheat sheet of which Claude models take `effort` and what works on Bedrock. Fine to base my cost review on it?**

I wouldn't trust it. On Claude Platform, per-model defaults, parameter support and per-platform feature availability all change across releases, so a saved list goes stale. That covers whether a model accepts `effort`, which effort levels it supports, what happens when `thinking` or `effort` is omitted, and whether a feature is offered on Amazon Bedrock, Vertex AI or Microsoft Foundry.

Each time one of those questions affects your cost estimate, look up the answer in Anthropic's current documentation or query the live Models API. An assumption carried over from an earlier release can be wrong for the model you call today.